**Running Claude Code without repo or home-directory configuration**

For a script that shouldn't pick up the `CLAUDE.md` files, MCP servers, skills, or hooks found in the repository or in your home directory, Claude Code offers a mode that skips all of them. Plan for authentication first, because a claude.ai login isn't used in this mode. Supply cloud provider credentials, an `apiKeyHelper` inside the `--settings` file, or `ANTHROPIC_API_KEY` instead. The mode is called bare mode, and the `--bare` flag turns it on.